Ten fields summarize a trial near the start of a protocol written to the NIH/FDA template. Title and Study Description come first, followed by Objectives, Endpoints, Study Population and Phase. Two descriptive entries cover the sites or facilities enrolling participants and the study intervention, and the table closes with Study Duration and Participant Duration. This table is the Synopsis, numbered 1.1, in the template bundled with the clinical-trial-protocol skill in Anthropic's `anthropics/healthcare` repository.